# From Project Files to Next Features: Stages of the Zoom App Quick Start

The Zoom plugin in the anthropics/knowledge-work-plugins repository carries a quick start for a Hello World Zoom App, found in its zoom-apps-sdk skill. After the project files (`package.json`, `.env`, `server.js` for the Express backend and `public/index.html` for the frontend) are written, the guide moves through three further stages.

**Stage 1: Local run.** Dependencies are installed with `npm install`. A tunnel is then opened with `ngrok http 3000`, and the developer copies the https URL that ngrok provides. That URL is written into `.env`, and `npm run dev` starts the server as the fifth and final step. In `package.json`, the `dev` script is defined as `nodemon server.js`.

**Stage 2: Marketplace configuration.** This work takes place on the app's pages in the Zoom Marketplace at marketplace.zoom.us. The App Credentials section supplies the Client ID and Client Secret, which are copied into the project's `.env` file, where they fill these two lines:

```ini
ZOOM_APP_CLIENT_ID=your_client_id
ZOOM_APP_CLIENT_SECRET=your_client_secret
```

The server combines these two values into a Basic `Authorization` header when it exchanges an OAuth authorization code for tokens. Also in this stage, the Scopes tab receives the scope `zoomapp:inmeeting`.

**Stage 3: Next steps.** The guide closes with three recommendations for extending the app:

- Seamless re-authorization comes from adding In-Client OAuth.
- Immersive experiences come from adding the Layers API.
- Marketplace approval calls for a review of the app's security headers.